The `disableWslSessions` registry value belongs under the Claude Desktop policy key, `HKLM\SOFTWARE\Policies\Claude`, and not under the `ClaudeCode` key that carries Claude Code managed settings. With the value set to `false` under HKLM on Windows, Claude Desktop v1.19367.0 or later permits WSL sessions even while `C:\Program Files\ClaudeCode\managed-settings.json` is present, so a deployed copy of that file should stay where it is. Desktop reads the policy whenever a WSL session starts, which means the app doesn't have to be restarted after deployment.